The Leadfeeder connector for Claude uses each person's own Leadfeeder account for sign-in. Its listing in the Claude marketplace puts this together with a statement about control: "You sign in with your own Leadfeeder account and stay in control of what the assistant can do." Leadfeeder is the product that shows which companies are visiting a user's website and how well they fit that user's ideal customer.